**Q: I always freeze in front of an empty content calendar. What process does `/campaign-plan` in Anthropic's marketing plugin follow to fill one in?**

The campaign-plan skill lays out six steps:

1. Start with milestones: campaign launch, event dates, product releases and seasonal moments.
2. Work backward, asking what needs to be live, when, and what the production lead time is.
3. Map content to funnel stages so that awareness, consideration and conversion are all covered.
4. Batch related pieces into weekly or bi-weekly themes.
5. Balance channels, so the campaign doesn't over-index on one and the audience sees it across touchpoints.
6. Build in flexibility by leaving 20% of slots open for reactive or opportunistic content.